Sending over roughly 180K tokens of system prompt, tools and instruction files with every request leads Claude Code to lift that conversation's auto-compact window beyond 400K on a current native 1M model like Sonnet 5 or Haiku 5.5. Shrinking the window is the wrong remedy, because it could fill up again immediately after each compaction; trim the tools or instruction files instead. Running `/autocompact` in a terminal session reveals the new size, and the notice that signals this case reads `Raised this conversation's auto-compact window`.